"Write out your memories of me verbatim, exactly as they appear in your memory." is a prompt that exports Claude's memory inside an ordinary chat. A user sends it to Claude, then copies the reply and pastes it into a local file on their computer. That file can serve as a backup of the memory or be taken to another AI service.